A math department head picks up a worksheet for struggling students and counts a diagram, a sentence frame and two hints crowded around a single problem. She also sees a vocabulary box at the top and wonders whether that should count against the page too.

The math reference of Anthropic's `k12-lesson-differentiation` skill sets a scaffold density cap of 1–2 embedded scaffolds per problem. Embedded scaffolds are those printed on every problem: an organizer, a sentence support or hint text. These count toward the cap. Header-level supports, such as a vocabulary box or sentence supports at the top of the worksheet, do not count. Teacher-side supports, such as manipulatives on request or conferring prompts, do not count either.

By that measure, her problem with four embedded supports is over the limit, while the vocabulary box can stay.